When search and AI assistants describe a business incorrectly, mismatched details across its listings are one of the most common causes, according to a checklist Anthropic publishes. To catch this, it compares the name, address and phone in local citations against the site for an exact match. It also verifies that the Google Business Profile is claimed, complete and right on hours and categories, looks at trade-specific directories read by both assistants and search, and weighs presence and recency on review platforms along with star count. The document is the seo-ai-visibility audit checklist in the Small Business plugin.